Kenji writes technical documentation for a software company. He wants the help agent's searches to bring back only pages from the company's own manual site, so that answers draw on the current manuals instead of old forum posts.

The agent is a Claude Managed Agents agent declared with the `anthropic_beta_agent` resource of the Anthropic Terraform provider. Its `web_search.allowed_domains` attribute, a List of String, makes the web search tool return only results whose host is one of the listed domains or a subdomain of one.

```terraform
# under tools.agent_toolset_20260401.configs
web_search = {
  allowed_domains = ["docs.example.com"]
}
```

A result hosted on `docs.example.com`, or on any subdomain of it, can be returned, and results from other hosts are not. Kenji cannot add `blocked_domains` to the same block, because `allowed_domains` cannot be combined with it.